An analyst who already has a company's SEC filings, trial protocol and patent documents saved on a computer does not have to upload them to Claude one at a time. Reading files straight from a local folder is something the Claude Desktop app can do. The folder route is optional, and uploading the PDFs together in one message remains the other way to give Claude the same documents for a financial analysis.